The `comments` skill in Anthropic's regulatory-legal plugin (claude-for-legal repository) lists specific risks and questions in the brief it gives non-lawyers to bring to an attorney. Under what could go wrong with a regulatory comment, it names adverse admissions, inconsistent prior positions and coordination-of-comment concerns with trade associations. Under what to ask the attorney, it suggests: "should we file at all; should we file jointly through a trade group; are there positions we should not take".